**Normalizing Claude Tag feed events into one table. Can I map `credential_id` everywhere and be done?**

No, because the field that holds a Bundle credential's `id` varies by Activity Feed event:

| Event | Field |
| --- | --- |
| `ccr_agent_proxy_credential_created`, `ccr_agent_proxy_credential_updated`, `ccr_agent_proxy_credential_deleted` | `credential_id` |
| `ccr_agent_proxy_rule_created`, `ccr_agent_proxy_rule_updated` for a credential | `injected_credential_id` |
| `ccr_agent_proxy_rule_deleted` for a credential deleted with the API | `cascade_trigger_credential_id` |

The last row has a condition: it covers credentials deleted with the Claude Tag API (beta, Claude Enterprise only). For any other rule event, match through the `ccr_agent_proxy_rule_created` event with the same `rule_id`, if the feed recorded one.